**What Agent Proxy blocks**

Agent Proxy, the network boundary for Claude Tag's sandboxes in an Anthropic-hosted environment, blocks any request that matches no connection rule, no domain entry and no environment setting. A domain entry is an item in an access bundle that lets a host through with no credential attached. Protocol is a second limit: only HTTP and HTTPS requests cross Agent Proxy at all. Claude Tag is Claude working in a team's Slack channels, available on Team and Enterprise plans.